**Q: I learn best by doing. Is there a hands-on way to practice deciding what to give to AI in Claude Academy's AI Fluency course?**

The lesson "A closer look at Delegation" includes an exercise for exactly this. Choose a simple, fairly small task from your work or personal life. Suggested examples are drafting an email, outlining a presentation, or planning a meeting or event. Next, start a conversation with Claude and tell it about the task you have in mind. The two of you then work out a simple delegation plan, which sets out which parts of the task you handle and which parts go to AI. The plan should draw on your strengths and on the AI's strengths.